For binding requirements on tasks in the Model Context Protocol (MCP), the current specification and its changelog are the authority. A developer who instead wants to see how the experimental tasks feature of the `2025-11-25` specification was designed and accepted can turn to SEP-1686, created on 2025-10-20. That proposal has Final status and is kept for history, so it leaves out every protocol change that came after its finalization.